**Q: After years of migrations I'd assume a "burndown" means every leftover marker gets a code fix. Is that how Anthropic's migration kit handles it?**

It isn't. The post-parity burndown prompt in the Claude Code Migration Kit, `prompts/06-post-parity.md`, has Claude classify every `BUG(port)`, `TODO(port)` and `PERF(port)` marker, the items the port deferred, into one of two groups: **fix now** or **document and close**. Each call comes with one line of reasoning. Only the first group is fixed. For a document-and-close marker, the resolution is written next to the marker, and the marker then comes out in one reviewed change. A marker can therefore leave the code with a written resolution in place of a fix.